**Q: Model reports async tool support. Request rejected anyway. Is the Models API wrong?**

Probably not. The `async_tools.supported` flag in Claude's Models API describes the model, and the Claude API can turn down an async tool request for reasons beyond it. Async tools are the feature that lets you answer a slow tool call right away and send its result later.

Two known causes of rejection on a model where the flag is `true`:

1. The particular call can't be async.
2. The organization has HIPAA readiness enabled.

These are examples, so other reasons are possible. The flag is firmer in the other direction: when it's `false`, a request with the `wait_20261101` tool or a `tool_result` block with `status: "running"` gets a 400 error.